Turning a multi-page PDF into one Python string for Claude to summarize takes three moves: open the file with `"rb"` for binary mode, build a reader from it, and loop over the pages while appending each page's text plus `"\n"`.

```python
import pypdf

with open(pdf_path, "rb") as file:
    reader = pypdf.PdfReader(file)
    text = ""
    for page in reader.pages:
        text += page.extract_text() + "\n"
```

The reader class comes from the `pypdf` package, and the Claude Cookbook guide "Summarization with Claude" (August 7, 2024) wraps this logic in a function named `extract_text_from_pdf`.